Aisha owns a billing service and wants one payments engineer to approve each change, but never someone who wrote it. Claude Approvals expresses this with a people list, the list of accounts in `.claude/approvals.yml` that count for a rule:

```yaml
seats: [{ count: 1, from: [acme/payments, "!pr/authors"] }]
```

An item with `!` takes accounts away. It has to be quoted, and it has to stand beside an item with no `!`. Inside a condition, the quotes are single, as in `"ANY pr/authors = [humans, '!acme/interns']"`.

The list can name accounts in these ways:

* One login, such as `ana-acme`, single-quoted in a condition
* A team of the repository's GitHub organization, such as `acme/payments`
* One bot, such as `bot:dependabot`, with no `[bot]` suffix; `bot:claude` means Claude's apps
* `pr/authors` or `pr/opened_by`, meaning the accounts that the fact holds

Only accounts with write access count.